A code review of a PHP migration to Amazon Bedrock's Messages-API endpoint has two things to check. One is the model string, which needs the Bedrock prefix: Claude Opus 5.5 is written `model: 'anthropic.claude-opus-5-5'`. The other is the client construction, where the Anthropic PHP SDK's `Anthropic\Client` gives way to `Anthropic\Bedrock\MantleClient`:

```php
// Before: Claude API
$client = new Anthropic\Client();

// After: Amazon Bedrock
$client = new Anthropic\Bedrock\MantleClient(awsRegion: 'us-east-1');
```

Adding the prefix does not make every model reachable. Claude Opus 5.6, Claude Sonnet 5.6, Claude Fable 5.2 and Claude Mythos 5.2 aren't on this client.